Self-preference is a bias of LLM judges (models used as graders) in evals on Claude Platform: a judge from the same family as a model under test tends to prefer outputs that resemble its own. The practical rule is to avoid using the exact model under test as its own judge. For close calls, a judge from a different model family or a small jury of judges is worth considering.